An alpha level of 0.05 goes with two-sided testing, the usual choice for superiority trials, while 0.025 goes with one-sided testing, the usual choice for non-inferiority trials. Either test sets a null hypothesis (H0), normally no difference between intervention and control on the primary endpoint, against an alternative (Ha or H1) claiming a difference or claiming non-inferiority. The clinical-trial-protocol skill in Anthropic's anthropics/healthcare repository has the protocol spell out these choices in Section 9.1.